The tool choice setting, spelled `tool_choice` in the Claude API, `toolChoice` in Java and PHP, and `ToolChoice` in C# and Go, can change without harming thinking blocks on models with preserved thinking. The effort level can change safely in the same sense. Either change may invalidate the prompt cache, but the thinking blocks in the conversation remain valid.